An antiques-appraisal agent researches auction history for dealers, and sometimes Claude's turn halts unfinished with `stop_reason: "pause_turn"`. The developer has nothing new to say to the model and wonders what to put in the next request.

The agent runs on message threads, the Messages API beta in which the server keeps the conversation and a continue request carries only messages added since the previous response. Here nothing has been added, so the array is empty:

```json
{
  "messages": [],
  "thread": {
    "type": "continue",
    "previous_message_id": "<paused response id>"
  }
}
```

These fields go on `POST /v1/messages` with the `message-threads-2026-08-12` beta header and without `system` or `tools`, since sending either on a continue request is a 400. Don't send a new `user` message while the turn is paused. If the request returns a 404, replay the full conversation, paused response included, in a new create request.